**Q: I'm adding null checks to my parser for the Claude API's `IncreaseRequestApproveResponse`. I believe `resolution` is empty until somebody, or something, settles the request. Is that so, and what else can be null?**

That is correct. `IncreaseRequestApproveResponse` is the approve response object for spend limit increase requests, and its `resolution` field, which says how the request was resolved, is `null` while the request is pending. Four more fields are nullable:

- `resolved_at: string or null`, in date-time format
- `resolved_by: SpendLimitIncreaseRequestResolvedBy or null`
- `spend_limit: SpendLimit or null`
- `spend_summary: SpendSummary or null`

The Claude API reference declares the other six fields, `type`, `id`, `actor`, `created_at`, `period` and `status`, without a `null` option.